To turn a brief classification request into a structured prompt, one Anthropic example adds a role, tagged inputs, explicit steps and a response format. The role is an AI assistant specialized in classifying customer support tickets. The placeholder `{{CATEGORY_LIST}}` goes inside `<category_list>` XML tags, and `{{TICKET_CONTENT}}` goes inside `<ticket_content>` tags. Steps follow the line "Please follow these steps to complete the task:", and the format follows "Use the following structure for your response:". These elements make up the improved prompt in the prompt-improvement example on Anthropic's coding solutions page at claude.com/solutions/coding.